A team on Claude Platform on AWS that wants a principal kept to its production workspace has to write a custom IAM policy, placing that workspace's ARN in `Resource`, for example `arn:aws:aws-external-anthropic:us-west-2:123456789012:workspace/wrkspc_01AbCdEf23GhIj`. Choosing a narrower AWS managed policy does not achieve this. `AnthropicReadOnlyAccess`, `AnthropicInferenceAccess`, `AnthropicLimitedAccess`, `AnthropicSelfHostedEnvironmentAccess` and `AnthropicFullAccess` all lack a workspace restriction, because each of the five is applied to `Resource: "*"`.